**Q: I asked for users to join Zoom meetings inside our app. The code calls `/v2/meetings` and hands back a `join_url`. That counts as an embedded join, doesn't it?**

It does not, according to the wrong-path detector in the Meeting SDK preflight runbook of the partner-built Zoom plugin (Anthropic's knowledge-work-plugins repository). That check separates the SDK path from the REST path.

An implementation that produces `join_url` links instead of SDK join calls is on the REST path. And when the user asked for an embedded in-app join experience, code that depends on `GET/POST /v2/meetings` is on the wrong path. The Zoom Meeting SDK route instead needs a signature endpoint and a frontend join through `ZoomMtg` or `ZoomMtgEmbedded`.